**Listing a session's events after an archive**

Listing the session's events is how a Claude Managed Agents (beta) client reads the closing events of dynamic workflow runs once an archive has been accepted. The archive ends every run still open with `result.type: "stopped"`, but the run's `workflow_run.status_ended`, along with the `phase_ended` of any phase that was open, isn't delivered on the stream. Deleting offers no equivalent: once a delete is accepted, no `workflow_run` event reports that the session's runs have ended.